After an early-July update, a help desk technician at a logistics company noticed that newly set up computers no longer got Anthropic's standard plugin catalog added on their own. She also found a line in the company's configuration, `disableDefaultPlugins`, and wondered whether it was the cause.

It wasn't. Claude Desktop v1.18286.0 (2026-07-02) stopped automatically adding Anthropic's default plugin marketplace on third-party (3P) deployments, which is how her company ran the app. The same release removed the `disableDefaultPlugins` managed configuration key, which had no effect on those deployments.

The replacement route was `allowedPluginMarketplaces`, a managed configuration key in beta. Administrators were to provision marketplaces through it, and the git repositories configured there appeared under the plugin Directory's Organization tab. The technician passed this on to the administrator, who listed the marketplaces that staff should have.